Months ago, Beatriz added a cautious permission rule so that Claude Code would ask before running any shell command. Now she wants Claude to follow a WebSocket feed of build events. She allowed `Monitor`, the tool that watches things in the background, yet she is still prompted each time.

The older rule is the cause. A deny or ask rule written `Bash` or `Bash(*)` covers every Bash command, and it covers Monitor's WebSocket watches too. That rule is what to look for when Claude Code refuses such a call, or prompts despite a `Monitor` allow rule. Ask rules, and deny rules added mid-session, cover these watches in v2.1.319 or later.

Beatriz narrows the rule to the commands she actually cares about:

```
Bash(rm *)
```

With the blanket rule gone, the watches can run.